**Questions and Answers: Why Rogo Says Model Intelligence Is Not Enough for Finance**

These answers report the views of Strib Walker, Head of Product at Rogo, an AI platform built for finance, as given in a customer Q&A with Anthropic.

*What do general models handle, and what do they miss?*
Walker said they may understand standard financial line items from a 10-K filing. What they often miss is nuance: the ratios that matter most, the appropriate peers, and the way information should be presented.

*Why is a general standard of correctness insufficient?*
In his view, much of what makes something "right" in finance is highly specific to context. It shifts with the specialty, the firm, the industry, the team, and even individual senior preferences. He concluded that finance demands very bespoke tools, and called the difference between "looks right" and "is right" enormous.

*Was this always the focus of Rogo's work?*
Early on, Rogo was proving that frontier models could do serious finance work at all. The focus moved as the underlying models matured, toward deeper firm-specific intelligence, the orchestration of multiple models, and end-to-end agentic workflows built from point capabilities. Walker said that path led to Felix, Rogo's agent orchestrator, and to the deeper integration of Claude into the platform.

*What does he advise an institution that is new to AI?*
His advice centered on operationalizing it effectively. "Having strong underlying intelligence is important, but making it usable in real workflows takes time and effort," he said. The effort he had in mind was the building of processes, integrations, and validation layers around that intelligence.